Marketing reviews at Anthropic went from three days to 24 hours, the company reported, with easy fixes handled before a lawyer looks at the draft. The cause was a legal review tool based in Slack that pulls redlines automatically from the legal team's playbook, built with Claude by a team that doesn't write code. A second internal case concerns a lengthy executive business update that became an interactive page, kept current by an entire team working with Claude; that one came from Anthropic's finance team.